**Three tiers of SaaS contract terms**

Always push, fight only when the deal is material, or let it slide: a legal team's playbook should sort SaaS contract terms into these three kinds so that a review knows which battles to pick. If the sorting is absent, Claude is told to ask. In Anthropic's claude-for-legal repository, this guidance comes from the saas-msa-review skill, and the place for the three-way split is the `SaaS positions` section of the commercial-legal plugin's CLAUDE.md.